# The life of a `wag` credential through a rollback

In self-hosted Claude Managed Agents, a `wag` vault credential lets an agent reach an MCP server through workload authorization grants (beta): the server signs a JWT for the agent and trades it at an authorization server for an OAuth token. A rollback puts this credential through three phases.

**Record.** Ahead of the rollback, a caller with read access to every vault, such as an `admin`, saves the API's record of each active `wag` credential.

**Preserve.** Each recorded credential and its vault stay where they are, even when an error advises deleting the credential. A restore can still remove one, and sessions then call that MCP server using another credential or none.

**Rebuild.** Once on a release that has grants, the operator sets `agent_identity.wag` and replaces every credential that's missing or changed, using the ordinary steps for giving an agent access:

```bash
ant beta:vaults:credentials create \
  --vault-id vlt_011CZkZDLs7fYzm3hXhGLUvx \
  --display-name Tickets \
  --beta managed-agents-2026-04-01,self-hosted-2026-12-01 \
  --auth '{type: wag, mcp_server_url: "https://mcp.example.com/tickets", scope: "tickets:read"}'
```

If a restore took place, two tasks are added: redo each deletion made since the backup, and stop again any agent whose access had been stopped.

Throughout the rollback, the credential and authorization server hosts are kept out of the `mcp` lists, `CMA_MCP__ALLOWED_HOSTNAMES` and any other setting they had to be removed from. They return last, after the setting, the replacements and any repeated deletions and stops are complete.